**Q: Claude stopped mid-turn with `pause_turn`, and my user has already queued another question. I'm on message threads. Can one request resume and ask?**

No, hold the question back: a new `user` message must not be sent while the turn is paused. On a Messages API message thread (beta, header `message-threads-2026-08-12`), you resume with a continue request that points at the paused response and has an empty message list:

```json
{
  "messages": [],
  "thread": {
    "type": "continue",
    "previous_message_id": "<paused response id>"
  }
}
```

As with any continue request, omit `system` and `tools`. Threads are best-effort, so this request can return a 404. In that case replay the full conversation from your own copy in a new create request, and include the paused response in it.